Replacing a research preview tunnel marked "This is a beta tunnel" in Claude Enterprise begins with a fresh MCP tunnel install that is taken as far as a test tool call. Both ways of deploying the tunnel stack include that test. On a Linux host, the install uses Docker Compose, and on Kubernetes it uses Helm. In either case the replacement runs next to the old install, takes the name `mcp-tunnel-3` in place of `mcp-tunnel` in every step and command, and keeps its files in their own directory.